# On-call notes: two limits of the Security posture check

The daily Security posture check compares attestation activities your SIEM stored from the Compliance API Activity Feed with the Security posture endpoint's current results. On-call staff should know about two cases where the comparison cannot settle the matter itself.

## An organization goes from 200 to 404

The trigger is an organization that answered with a 200 in the past and now returns a 404 across several consecutive runs. Involve a person once.

1. Ask someone who can open the Security posture page whether the page was turned off for that organization.
2. If it was not turned off, contact your Anthropic representative. Possible causes are that the organization was deleted, or that your access, Security posture, or the endpoint ended for the organization.

The bookkeeping is the same for every cause:

- Resolve the organization's placeholders (records that stand in for what one source lacks) and its unresolved mismatches, without review.
- Leave the organization in the call list, so that each run still calls it.
- If a 200 comes back, reopen what you resolved.

## An attestation the response does not show

On an automatic control, the response can leave an attestation out. If the matching activity is also absent from your store, the check has no way to find the gap. The response either says nothing about the attestation or shows only the `status` `failed`, and that value resembles what the automatic check reports. A quiet run therefore does not prove that your store holds every attestation activity for automatic controls.